The system prompt and tools on an on-demand compaction request should be the ones the rest of the conversation uses. On-demand compaction is the Claude API beta (header `compact-2026-09-04`) that returns a summary when sent the `compaction` parameter. A conversation that never had a system prompt or tools is compacted without them. On a model with preserved thinking, a mismatch invalidates the thinking in any turns the application keeps.